FreeBSD is not a supported platform for Claude Code, and the installer reports it as unsupported. That behavior differs from older releases: before v2.1.205, the installer treated FreeBSD as Linux and downloaded a binary that couldn't run. Prebuilt Claude Code binaries exist only for eight `darwin`, `linux` and `win32` targets, and FreeBSD is not among them.